Fatima maintains a nonprofit's website from the Code tab of the Claude desktop app. The project's `.claude/settings.json` has a starting mode of Manual, yet new sessions in that folder edit files without asking.

The desktop app reads the same settings files as the Claude Code CLI and applies `permissions.defaultMode`, the starting permission mode, to new local sessions. However, a mode picked in the mode selector during a local session is remembered per folder and outranks a `defaultMode` in the project's `.claude/` settings. Fatima once picked Accept edits there, so she should pick Manual again. Plan is the exception: choosing it affects that session only.

The remembered choice isn't a guarantee. A new local session can still start in a `defaultMode` from `~/.claude/settings.json` or managed settings, so she should check the permission mode before sending her first message.